About 1,024 extra tokens is the allowance shared by two workload types when Messages API code that ran without thinking moves to Claude Sonnet 5.6 at `low` effort. The amount is added to `max_tokens`. The two types differ in the advice attached. Chat and support workloads should be tested before switching, since replies from Claude Sonnet 5.6 can begin later. The other type, classifiers, is simply recommended to move.